An IT administrator at a logistics company, whose staff are on a Team plan, gets a request from a dispatcher. At home, on his personal Max subscription, Claude opens desktop programs and clicks through them for him, and he wants the same thing at work for an internal dashboard.

The capability he describes is computer use, which lets Claude click, type, and open apps directly on the screen in Cowork and Claude Code within Claude Desktop for macOS and Windows. It is in beta and limited to Pro, Max, and Ultra plans. Team and Enterprise plans don't have access to computer use at this time, so the administrator can't offer it on the company's plan. An Enterprise plan wouldn't change that answer. The dispatcher's personal Max plan qualifies, which explains why the feature works for him at home.